# Version checklist for Claude Code Remote Control

Remote Control lets you drive a local Claude Code session from claude.ai/code or the Claude mobile app. Several of its remote abilities have a minimum Claude Code version, so compare your version with this table when one of them doesn't work from your phone or browser.

| Minimum version | Ability | How to use it |
| :- | :- | :- |
| v2.1.221 | `/autocompact` | Give the window size: `/autocompact 500k` |
| v2.1.238 | Reviving a crashed server-mode session | Message the session from a connected device |
| v2.1.260 | `/advisor` | Give a model, `/advisor opus`, or `off` to disable the advisor |
| v2.1.281 | `/focus` | `/focus on`, `/focus off`, or no argument to toggle the focus view |
| v2.1.345 | `/plan`, `/subtask` | Give the task: `/plan fix the auth bug` |
| v2.1.345 | `/autofix-pr` | Select **Start auto-fix** when the app asks |
| v2.1.345 | `/ultrareview` | Select **Run ultrareview** when Claude Code asks |

Meeting the version is not always enough:

- All four v2.1.345 commands also need feature-flag fetching turned on.
- After **Start auto-fix**, a cloud session starts, and your instructions go into that cloud session.
- Crash recovery applies to sessions served by `claude remote-control`. When that server was started with `--spawn=session`, `--continue`, or `--session-id`, a crash makes the server exit, and it needs a restart.
- A remote `/focus` affects just the current session in both its forms. Your saved selection doesn't change.